Gaurav Yadav opens his terminal on a Monday to find that the cloud admin has removed access to the model his team uses by default on Amazon Bedrock. Will his sessions simply break?

Since Claude Code 2.1.285, Bedrock and Vertex AI sessions handle this by switching to an older available model of the same tier instead of failing. Session titles and summaries fall back along with the main model.

The release also trimmed repeated work at launch. The start-up model checks on Bedrock and Vertex remember models the account cannot use for up to a day, instead of checking them again every time Claude Code starts.